**Does the Zoom plugin's AI-powered Team Chat bot use case fit your project?**

*What is it, and where is it found?* It is a use case named "AI-Powered Team Chat Bot with LLM Integration", part of the Zoom plugin at `partner-built/zoom-plugin` in Anthropic's `knowledge-work-plugins` GitHub repository. It describes building a Zoom Team Chat bot whose natural language understanding comes from an LLM, a large language model.

*Must the model be Claude?* The use case names Claude or GPT as the model for understanding messages.

*Which goals does it match?* It fits a bot that should answer queries phrased in natural language, start the creation of Zoom Meetings, search and retrieve chat history, and give intelligent assistance across Zoom products. Those four abilities make up its stated scenario.

*Is it limited to chat?* The bot is meant to be chained with other Zoom skills in the plugin, so that one request passes from the chat skill to another skill and back.

*What does a chain look like when the user wants to find a person?* The use case gives the command `/bot who is John Doe?`. The `zoom-team-chat` skill receives the query. The LLM identifies the intent, the action being requested, as "find_user". The `zoom-rest-api` skill then searches users, and `zoom-team-chat` shows the user info in chat together with a "Send DM" button for starting a direct message.